**I've only ever pointed `claude plugin validate` at individual plugins. Is there an equivalent linter for a Claude Code marketplace file?**

It's the same command. Give it the marketplace directory instead of a plugin directory:

```bash
claude plugin validate ./my-marketplace
```

Claude Code then examines `.claude-plugin/marketplace.json`, the catalog file in that directory, and checks three things: that the JSON syntax is sound, that the required fields are present, and each plugin entry. A valid file produces `✔ Validation passed` as the final line.

One gap to know about: an entry whose `source` points to a nonexistent directory still passes validation. That mistake surfaces at `claude plugin install`, which fails with `Source path does not exist: <path>`.